**Is there an "are you sure?" step after Save changes on a live Linked billing app? I'd like a last look before anything sticks. Our organization pays Anthropic by invoice.**

There isn't one, so take that look before you click. If your organization has invoiced billing (invoiced by Anthropic for API usage, with no prepaid credits), an edit to a live Linked billing app is saved when you click **Save changes** in the Claude Console. No confirmation appears afterward, the Console runs no domain check, and Anthropic doesn't review the change.

That includes edits to the homepage or a redirect URI, which for other organizations can lead to a domain check. Linked billing is in beta as part of Claude Platform OAuth, and this behavior can change during the beta.